A fetched page can be missing from the very response in which Claude asked for it. That happens in the Claude API when Claude calls `web_fetch`, a server tool, directly and in the same group of calls as a tool that your own code executes. Send your client `tool_result` blocks and look at the start of the following response. The postponed output comes first, ahead of the new text Claude generates, and the response has its own `stop_reason`, for example `end_turn`. For web fetch, that leading block has the type `web_fetch_tool_result`.